**Is there a single "access" endpoint that works for any plugin, no matter who made it?**

No. In the Plugins API, which is available to Claude Enterprise organizations only, the right call depends on who owns the plugin. For a plugin owned by a member, read its shares, which record who the owner has shared it with: `GET /v1/organizations/plugins/{plugin_id}/shares`. For a plugin owned by the organization, read its installation settings: `GET /v1/organizations/plugins/{plugin_id}/installation_settings`.

Each endpoint rejects the other kind of plugin. An organization-owned plugin returns `404` from the shares endpoint, and a member-owned plugin returns `404` from the installation settings endpoints. Check the plugin's owner first and branch on it. Both reads require the `read:plugins` scope on an Enterprise Admin API key.